**Restoring SCIM or JIT provisioning in a Claude child organization**

A parent organization removes its last directory or last SSO, connects a directory some time afterward, and finds that child organizations are still adding users by invitation. Nothing reverts on its own. An admin of each affected child organization has to open that organization's admin settings and select SCIM directory sync or just-in-time (JIT) provisioning once more. Until then it stays on invite-only provisioning. This is how Claude centralized management works under the multiple identity providers beta, on Enterprise plans and Claude Platform.